Lars wants to learn whether his failing integration tests die at once or only after a long run. He tried noting timestamps around each of Claude's tool calls, but the numbers were inflated by the minutes he spent away from his desk before approving a command.

Claude Code already measures this for him. The input to a `PostToolUseFailure` hook, which runs when a tool that started executing fails, can include `duration_ms`, the tool's execution time in milliseconds. Time spent in permission prompts is left out, and so is time spent in `PreToolUse` hooks, the handlers that run before a tool call. A value of `"duration_ms": 4187` therefore means that the tool itself ran for about 4.2 seconds. The field is optional, so Lars should write his logger to accept input that lacks it.